An academic citation manager has Claude fetch papers from journal sites. Its developer screens body text carefully but passes tab titles and download failure messages straight through, thinking of them as browser bookkeeping.

For the browser use tool (`browser_toolset_20260801`), those fields deserve the same suspicion as body text. Everything a page supplies is untrusted input, because any page can contain text written to manipulate Claude. That covers what you report in a `browser_state` block, the content block describing the browser's tabs and downloads: tab titles, tab URLs, and each download's `url`, `path`, and `error`.

How you read the page matters as well. Build page reads from what the page renders, either the accessibility tree (the page's structure of elements and controls) or the visible text. Avoid raw DOM source, so that text hidden from a human reader doesn't reach Claude.